**List scrollbars and `N more` rows in fullscreen rendering**

List panels in Claude Code's fullscreen rendering (research preview), such as `/skills`, `/mcp`, and the Installed list in `/plugin`, show a scrollbar beside a list with more rows than fit while the pointer is over it. Click the track to jump to that point or drag the thumb (v2.1.281 or later). With v2.1.286 or later, a bar that has `↑` and `↓` arrows scrolls one row per click and keeps scrolling while an arrow is held, and clicking a `↑ N more` or `↓ N more` row jumps to that end of the list without choosing an option.